A `rejected` status or an `inactive` feature on a user profile doesn't call for the same action for every customer of a platform that offers Enterprise Frontier Safeguards (EFS). The standard EFS handling of those two readings is set aside when the customer receives zero data retention in place of EFS. For that customer, the platform acts on either reading by following the rules for stopping zero data retention, abbreviated ZDR.